A team that tested version 4 of its agent may want new sessions to use exactly that version, even after later ones exist. In the Claude Managed Agents beta, a bare ID string does not do this, because it resolves to the newest version of the agent. The version has to be stated in an object, passed as the `agent` field of CreateSession:

```json
{
  "agent": { "type": "agent", "id": "agent_def456", "version": 4 },
  "environment_id": "env_abc123"
}
```